**I swapped Claude Sonnet 5.6 for Claude Fable 5.2 and left the effort setting untouched. Am I still running at the same level?**

You aren't. With no value supplied, the effort parameter on the Claude API defaults to `high` for Claude Fable 5.2, while Claude Sonnet 5.6 defaults to `medium`. Claude Opus 5.6 and Claude Haiku 5.5 also default to `medium`, so a move from any of those three raises your effort level unless you set it yourself.

Effort matters here because Claude Fable 5.2 uses adaptive thinking, in which the model decides how much to think and effort steers that decision. Adaptive thinking is always on for this model. To change thinking depth, choose an effort level explicitly.